Keeping the Model Context Protocol (MCP) community healthy, safe and welcoming is a job of its own, centered on enforcing the Code of Conduct instead of on technical work. It suits a contributor who is already at least a Member, stays composed and judges well in community interactions, knows the Code of Conduct and community guidelines, and treats sensitive matters discreetly and fairly. With sponsorship from a Core Maintainer or a Lead Maintainer, that person can become a Community Moderator, as described in SEP-2148, the Final contributor ladder proposal from 2026-01-15.